A freelancer is quoting three jobs in one week: a bakery franchise on Microsoft's cloud, a furniture mover on Google's, and a cinema on Amazon's. All three want customer comments sorted into categories that their software can act on, and she would rather not promise something that is still in testing.

She can build each on structured outputs, the Claude Platform feature that makes Claude's response follow a JSON schema sent with the request. The feature's status is stable, and it is stable on each of seven platforms:

- Claude API
- Amazon Bedrock
- Amazon Bedrock (bedrock-runtime)
- Claude Platform on AWS
- Claude Models on Google Cloud (Anthropic managed)
- Claude Models on Google Cloud (Google managed)
- Microsoft Foundry

The bakery maps to Microsoft Foundry, the mover has two Google Cloud options, and the cinema has three on the Amazon side.